**`constant.AgentMessage` in the Claude Go SDK v2**

`constant.AgentMessage` is a type from the `shared/constant` package. In v2 of the Claude Go SDK (API version `2026-10-21`), types like it replace the removed single-member enums on beta Managed Agents structs. If you declared a variable, field, or parameter with a removed enum type, give it the field's new type. `constant.ValueOf[constant.AgentMessage]()` returns the value. For a response, compare with the plain string:

```go
// Before
switch event.Type {
case string(anthropic.BetaManagedAgentsAgentMessageEventTypeAgentMessage):
}

// After
switch event.Type {
case "agent.message":
}
```